MCP protocol revision 2026-07-28 is one of the server-side requirements for MCP tasks in Claude Code outside the cloud. An MCP task is a long job that a Model Context Protocol server runs itself. For a tool call to become one, the server has to support tasks and be an HTTP, stdio or claude.ai connector server connected on that revision. Other conditions, about the session and where the call comes from, apply as well. With every condition met, the server still decides call by call whether to start a task.